**`test_message_renderer.py` in the Browser Use Demo**

`test_message_renderer.py` is the file that tests the MessageRenderer class of the Browser Use Demo, Anthropic's Playwright browser automation example in the claude-quickstarts repository. It covers initialization with various state configurations, rendering of all message types (string, dict and ToolResult), and conversation history rendering with complex structures. The file also exercises edge cases such as empty messages, None values and circular references, error handling for malformed data, missing fields and exceptions, Unicode and special characters, and performance with large messages.